Marguerite, who builds firmware, set up a lint step to run whenever Claude writes a file. Claude Code listed it in `/hooks`, the view of active hook configurations, yet the linter never ran and no error appeared on screen.

When a hook is listed but never fires, the first suspect is its `matcher`, the string naming the tools that trigger it. Hers read `"Wirte"`. No tool has that name, so the matcher matched nothing and the hook failed silently. Claude Code gives no sign of a misspelling like this, which means she has to read the value letter by letter.

Changing it to `"Write"` corrects the mistake. Capitalization counts too, since matching is case-sensitive and tool names start with a capital: `Bash`, `Edit`, `Write`, `Read`. A lowercase `"bash"` leaves a hook just as inactive.